Whether a memory store (a workspace-scoped container for agent memories) has been archived, and when, can be read from a single value: `null` means it has not been, and an RFC 3339 timestamp records the moment it was. The step is permanent, as there is no way to undo archiving. The Anthropic Terraform provider reports this value in `archived_at`, a read-only attribute of `anthropic_beta_memory_store`.